With a grant deadline two days away, a researcher has no patience for relearning where things are in Claude and wants the previous layout again.

She has the new look, the beta layout for Claude on the web and Claude Desktop that is rolling out gradually on Free, Pro, Max, and Ultra plans, and she can leave it from her computer:

1. Click her initials or name in the lower left corner.
2. Select "Back to the old look."
3. Click "Switch back."

Her chats and pins stay. Sections, the sidebar groups she made under her own headings, are hidden on some plans until she returns to the new look. Her other devices, including an iPhone or iPad, switch back as well.